**"Account" in preserved thinking maps to three things**

"Account" matters because thinking blocks from some models, Claude Sonnet 5.5 and Claude Opus 5.6 among them, work only in the account that produced them or a linked one. The term means your organization on the Claude API, Claude Platform on AWS, Claude Models on Google Cloud (Anthropic managed), and Microsoft Foundry. It means your AWS account on Amazon Bedrock. It means your Google Cloud project on Claude Models on Google Cloud (Google managed).